The shared-storage approach in SEP-2322, a Model Context Protocol (MCP) proposal created 2026-02-03, uses a persistent layer that all server instances can reach to match a client's reply with an ongoing tool call. The proposal noted that this requires special behavior inside the tool implementation to integrate with the storage. At the time of the proposal, the MCP SDKs had no special hooks for that kind of integration, which made in-line code very hard to write through them. The proposal is a Final historical record and describes the SDKs as they were then.